Claude Code cloud sessions don't depend on the user's laptop staying open. A cloud session runs on cloud infrastructure, so shutting the lid leaves it running. The user can return to it from any device, either to check on its progress or to steer it. For example, a developer can start a bug fix in the browser at claude.ai/code, close the laptop, and look in on the session later from the Claude mobile app.